A platform engineer named Tomás looks after forty GitHub repositories. His manager asks for automated feedback from Claude on pull requests, and Tomás starts planning a week of copying a workflow file into each repository and getting every change merged.

He can drop that plan if the company uses Code Review. Its reviews run on Anthropic infrastructure, so the repositories being reviewed need no workflow files added to them.

Setup happens on claude.ai. Provided the organization qualifies for Code Review, an Owner or Claude Ship admin of the Claude organization opens **Organization settings > Claude Ship** and turns on the switch under **Review**. That person connects a GitHub account, makes sure the Claude GitHub App can access the repositories, and selects the ones to review. Adding each repository requires write access to it from the connected GitHub account.